Tomasz, a platform engineer, found a set of scripts for keeping a coding agent on track over long jobs. He wanted to know whether his team could depend on it as a finished tool and send fixes upstream.

The repository he found, anthropics/cwc-long-running-agents on GitHub, is titled "Harness Primitives for Long-Running Claude Agents". It was built as the take-home for the Long-Running Agents station at Code with Claude 2026. Its README answers both of his questions. It says, "These are example ingredients, not a turnkey harness," and it describes the repo as an event demo that is not maintained and not accepting contributions. Tomasz therefore has no upstream route for his fixes. The use that the README describes is to open a file, see how the mechanism works, and copy what fits into his own project.